`order_by=updated_at` on the Claude Compliance API's remote session list (`GET /v1/compliance/apps/sessions/remote`, for sessions that run in the cloud) reaches back 30 days at most. On the first page, the `updated_at.gte` or `updated_at.gt` bound has to fall within that window, or the response is a 400 `invalid_request_error`:

```text
With order_by=updated_at, updated_at.gte or updated_at.gt must be within the last 30 days. To read older sessions, use order_by=created_at.
```